**Who picks between bash and a file write: me, the model, or the platform?**

The model chooses and the platform executes. In the agent loop of Claude Managed Agents, a beta feature, Claude reads the user's message and determines which tools the task calls for. Claude Managed Agents then runs those tool calls, with file writes and bash commands executing inside the session's sandbox. Your influence comes earlier, when you define the agent and decide which tools are available; give it only the ones it needs. As an illustration, a `claude-opus-5-6` agent asked for a Python script that saves 20 Fibonacci numbers to a file produces output similar to one `write` call followed by two `bash` calls, although the message names no tool.